New pods have rolled out for a car rental company's damage-report assistant, and they are not coming up healthy. The developer changed which Kubernetes Secret supplies the credential and now needs a way back.

On a Helm install of a Claude Enterprise MCP tunnel, a connect token change is complete only when no old pod is left and every new pod is Ready, which means connected to Anthropic. If the pods on a new Secret don't become Ready, recover like this:

1. Keep the old token. The Owner must not revoke it yet.
2. Set `tunnel.connectTokenSecret` in your values back to the old Secret name.
3. Apply that change.

Step 2 depends on knowing the old name, which is why the procedure has you record the value of `tunnel.connectTokenSecret` before you overwrite it with the new one.